**Q: Could someone decode `next((b.text for b in msg.content if b.type == "text"), "")` for me? It shows up in Python code that reads Claude Message Batch results, and I'm still learning.**

It extracts the answer text from a succeeded result. `msg.content` is a collection of content blocks, each with a `type`. The generator inside keeps only blocks whose type is `"text"`, and `next()` takes the text of the first match. The trailing `""` is the fallback, returned when the message contains no text block at all.

```python
for result in client.messages.batches.results(batch.id):
    if result.result.type == "succeeded":
        msg = result.result.message
        text = next((b.text for b in msg.content if b.type == "text"), "")
```

Selecting by type is the approach to use with the Message Batches API in the Python SDK, instead of grabbing whichever block sits first.